A pre-registered cost interval is a predicted cost range written down before a run, so that the result can be checked against it. In one prompt-cleanup experiment for a Claude-powered app, the cleaned cell (a cell is one tested configuration) had a point prediction of a ~32% cut. Both cleanup cells landed above the ceilings of their 80% intervals. They also sat inside the cost spread later measured across identical runs of the incumbent configuration. "Cost more" was therefore within noise, and "missed its pre-registered cost interval entirely" was the solid finding.